**Which Claude model does my Agent SDK workshop breakout use, and can I swap it for something faster or stronger?**

The main agent uses `"claude-sonnet-4-6"` by default, and you change it with the `MODEL` setting in the breakout's Python `config.py`. The Agent SDK workshop (anthropics/agent-sdk-workshop) suggests two alternatives: `"claude-opus-4-6"` when quality is the priority and `"claude-haiku-4-5"` when speed is.

```python
MODEL = "claude-opus-4-6"     # quality
# MODEL = "claude-haiku-4-5"  # speed
```

`MODEL` is the setting for the main agent. The workshop's six pre-built sub-agents, the helper agents such as `researcher` and `summarizer` that you enable with `SUBAGENTS`, are each listed as running on haiku.